Return the whole assistant message untouched, then add your tool's output after it: that is the sequence to follow when Claude has called a tool and its response included thinking blocks. The output goes in a `tool_result` block appended after the unmodified message. Following this order resolves the Claude API's 400 `invalid_request_error` whose message contains `` `thinking` or `redacted_thinking` blocks in the latest assistant message cannot be modified ``, which is raised when an application alters those blocks.